**Q: There's a file called `ant-did` in my Claude-3p folder. What is it, and does it have my email address in it?**

The `ant-did` file holds the random device identifier for Claude Desktop on third-party (3P). The app generates the identifier for the device and OS user account when it first launches in 3P mode, then writes it to the application-data directory. That directory is `~/Library/Application Support/Claude-3p/` on macOS, `~/.config/Claude-3p/` on Linux, and normally `%LOCALAPPDATA%\Claude-3p\` on Windows.

Your email address isn't in it, and neither is your name, because the value is random. If you sign in to Claude or Claude Console from the app, however, Anthropic can link the identifier to that account or its organization.